Restoring the earlier store is the procedure IT administrators use to bring back Claude for M365 data after a Microsoft 365 update on Windows. It runs on the affected PC in a PowerShell session signed in as the user. The procedure copies the earlier store, leaving that store's own folders unchanged, and renames the current store's folders rather than replacing them. The swap can therefore be undone, but undoing it removes the copies from the add-in together with anything the user created in them. Because the add-in reads one store at a time, chats created since the update don't appear while the earlier store is in place.